**Connected yesterday, starting a new conversation today**

Aiko teaches high school chemistry. Yesterday she linked her Google account to Claude so that it could see her calendar. Today she opens a fresh conversation to plan parent meetings and wonders whether she has to sign in to Google all over again.

She doesn't. The Google Calendar connector is connected once, from the connector settings. After that, Claude can use it in any conversation where she turns the connector on. To do that, Aiko selects **+** at the lower left of the message box, finds **Google Calendar** under **Connectors** or **Plugins**, and turns it on. Then she can ask about her schedule, for example "Do I have any conflicts next week?", or ask Claude to add or change an event.